**Q: I've always believed embeddings alone are enough for retrieval. Is there a concrete case where adding BM25 helped?**

Claude Academy's Building with the Claude API course shows one, using the query "what happened with INC-2023-Q4-011?". Vector-only search put the cybersecurity incident (Section 10) first, but placed financial analysis (Section 3) second instead of the more relevant software engineering section.

The course's hybrid `Retriever`, which merges vector and BM25 results with reciprocal rank fusion, returned a much better list:

1. Section 10: Cybersecurity Analysis - Incident Response Report
2. Section 2: Software Engineering - Project Phoenix Stability Enhancements
3. Section 5: Legal Developments

The result shows that combining semantic search (embeddings) with lexical search (BM25) can overcome the limitations of either approach used alone.